A city library's help kiosk sorts visitors' typed questions into "opening hours", "renewals" and "events". Since late April 2026 it has shown only its fallback message. A volunteer developer added retries with longer waits, and every attempt still came back as an error.

Retries cannot help, because the kiosk's Claude API requests name `claude-3-haiku-20240307`. That ID belongs to Claude Haiku 3, which Anthropic retired on April 20, 2026. After the retirement, all requests to the model returned an error, whatever the prompt and however often it was sent.

The fix is a change of model. With the retirement, Anthropic named Claude Haiku 4.5 as the recommended upgrade from Claude Haiku 3. The volunteer removes the retry workaround, points the kiosk's requests at Claude Haiku 4.5, and tries a few sample questions in each category.